`meeting.sharing_started` is the Zoom webhook event triggered when a screen share begins. In the meeting event reference of the partner-built Zoom plugin for Claude, found in the anthropics/knowledge-work-plugins repository, its key payload fields are `participant` and `sharing_details`. The paired event, `meeting.sharing_ended`, is triggered when the screen share ends, and the reference lists a single key field for it, `participant`.